**Worked example: planning a meeting-notes bot with `/build-zoom-bot`**

Suppose a developer has installed the partner-built Zoom plugin for Claude from Anthropic's `anthropics/knowledge-work-plugins` repository. She invokes `/build-zoom-bot`, the plugin's skill for Zoom bots, recorders, and real-time media workflows, and writes, "I want a bot that takes notes in our team meetings."

Her request leaves the bot's role open. The skill's first instruction to Claude is to clarify whether the bot needs to join, observe, transcribe, summarize, or act. Taking notes could mean several of these, so she narrows it down: the bot should join, transcribe, and summarize, and it should take no action in the meeting.

The word "transcribe" raises a second question. One of the common mistakes that the skill lists is handling batch transcription and live media as though they were one workflow. She therefore has to say which she wants, and she decides that the bot must process live media while the meeting runs.

The fourth and final step of the workflow directs Claude to point out environment and lifecycle constraints early, so these belong in this planning conversation, while the design is still open.

Her draft plan stops at the moment the meeting ends. That gap matches another mistake on the skill's list, which is forgetting post-meeting storage and retry behavior. She adds two items to the plan: where the transcript and summary are stored after the meeting, and how the system retries when a step fails.